Step 2 of the `restock` skill in Anthropic's Small Business plugin has `inventory-planner` draft a purchase order (PO) per vendor for the approved lines, plus an email written in the owner's voice. Both wait for an explicit yes that is separate from the earlier buy-list approval, and Claude is told to state the vendor, the line items and the total before asking. The skill explains that approving the buy list is agreeing on what to order, while sending the PO is committing the money and spending the vendor relationship.